Aisha handles procurement and has three things to share in Slack: a photo of a damaged shipment, a PDF invoice, and a spreadsheet of past orders. She assumes the spreadsheet must be converted to PDF or screenshotted before the assistant can use it.

No conversion is needed with Claude Tag, Claude working in a Slack workspace. It handles attachments in two ways. Images and PDFs it reads directly. Any other file type, including spreadsheets, code, archives and documents, goes into its working files, and Claude opens it from there when the task calls for it.

Aisha attaches all three to one message, keeping the image under about 3.75 MB, the PDF under 5 MB and the spreadsheet under 100 MB, and writes:

```text
@Claude compare the invoice with the order history and note what the photo shows is damaged.
```